**Q: I develop a Claude Code plugin and also have the marketplace release of it installed under the same name. I assume that loading my local copy with `--plugin-dir` makes the local one win. Correct?**

Correct as of Claude Code 2.1.74, with one exception. That release changed `--plugin-dir` so that a local dev copy overrides an installed marketplace plugin with the same name. The exception is a plugin that is force-enabled by managed settings: in that case the override doesn't apply. If your local copy fails to take precedence over the installed one, check whether managed settings force-enable that plugin.